**Which model keeps an eye on its own remaining space?**

*I want a Claude model that notices how much of the window is left and plans around it. What's that called, and what can I pick?*

The feature is context awareness: the model tracks its remaining context window, also called its "token budget," throughout a conversation and manages tasks against the space that's left. Exactly two models have it, Claude Sonnet 4.5 and Claude Haiku 4.5.

Your platform affects the choice. Claude Sonnet 4.5 is retired on Anthropic-operated platforms, so it isn't an option there, and Anthropic's model deprecations page gives the retirement date and recommended replacement. Partner-operated platforms set their own retirement schedules, so check with the partner if you use one.